A sudden shift in a series' level or trend is a change point, whereas a single data point that breaks the pattern is an anomaly. A series can also rise or fall in a sustained way (trend), repeat weekly, monthly, quarterly or annually (seasonality), differ between weekdays and weekends (day-of-week effects), or drop or spike near known holidays (holiday effects). Those six are the temporal patterns that the `/explore-data` skill, from the data analyst plugin in Anthropic's knowledge-work-plugins repository, directs Claude to look for in time series data.